# Questions and answers: entity documentation in data-context-extractor

**What is data-context-extractor?**
It is a skill in the data plugin of Anthropic's anthropics/knowledge-work-plugins repository. It draws company-specific data knowledge out of analysts and produces a tailored data analysis skill, consisting of a SKILL.md file and reference files.

**Which kinds of documentation does it standardize?**
Its Reference File Standards cover three: documentation of tables, of metrics and of entities. An entity is a thing in the business, such as a user, an account or an organization.

**What should an entity's documentation contain?**
Six fields are listed. Entity Name records what it is called. Definition states what it represents in the business. Primary Table tells the reader where to find the entity, and ID Field(s) tells how to identify it. Relationships describes how it relates to other entities. Common Filters lists the standard exclusions, such as internal and test.

**Where does a rule like "leave out test records" belong?**
For an entity, it goes in Common Filters, the field reserved for standard exclusions.

**Is any of this checked before the skill reaches the user?**
Yes. The skill's Quality Checklist tells Claude what to verify before delivering a generated skill. Three of its items bear closely on entities and vocabulary: that the entity disambiguation section is clear, that key terminology is defined, and that standard filters and exclusions are documented.

**What does "entity disambiguation" mean here?**
It means sorting out which thing a word refers to. In Bootstrap Mode, which creates a skill from scratch, this topic is marked Critical, and Claude asks: "When people here say 'user' or 'customer', what exactly do they mean? Are there different types?"